`connectionTimeout`, `requestTimeout` and `taskTtl` are millisecond settings in an MCP Inspector catalog entry. `connectionTimeout` is the connect-time timeout. It defaults to `30000`, `0` disables it, and anything above `2147483647`, the longest a timer can wait, is clamped to that number. `requestTimeout` is the timeout for each request. `taskTtl` is the time to live (TTL) for tasks created with **Run as task**, with a default of `60000`.

```json
{
  "command": "node",
  "args": ["build/index.js"],
  "connectionTimeout": 0,
  "requestTimeout": 45000,
  "taskTtl": 120000
}
```